The upgrade of a Go crossword-hint bot builds cleanly, yet two bugs appear when it runs. Rewording a copied question also rewrites the saved history, and one message conversion now returns an error.

Both come from behavior changes in the Claude Go SDK v2 (API version `2026-10-21`).

First, `MessageParam` is a union of pointer fields, so a copy points to the same message as the original. Setting `duplicate.OfUser.Content` changes both. In v1, setting `duplicate.Content` changed only the copy. For an independent variant, build a new message:

```go
variant := anthropic.MessageParam{OfUser: &anthropic.UserMessageParam{
	Content: blocks,
}}
```

Second, `mcp.ToMessage` returns an `*mcp.UnsupportedValueError` when the role is anything other than `user` or `assistant`. Version 1 copied any role into the message. The bot needs to handle that error, or pass only messages with those two roles.